The managed policy `AnthropicSelfHostedEnvironmentAccess` carries the AWS IAM action that self-hosted sandbox workers on Claude Platform on AWS depend on: `aws-external-anthropic:ProcessEnvironmentWork`. With that action, a worker can poll an environment for work items, acknowledge them, send heartbeats, stop them and post results. Grant `ProcessEnvironmentWork` only to principals that run self-hosted environment workers, and keep that in mind when attaching this policy, since it includes the action.